To move Claude Cowork's web tasks from the Chrome extension to the side-panel browser, or the other way around, open the Claude Desktop app and go to Settings > Cowork. There, select either "Built-in browser" or "Chrome (Claude in Chrome)". The selection can be changed whenever needed, and it acts as a default, since asking Claude to use the other browser overrides it. The setting that holds this choice is labeled "Preferred browser".